The settings form in a property manager's maintenance-agent tool offers one selector with three choices: cloud, our servers, restricted network. Picking "restricted network" leaves nobody sure where the commands run.

The form merges two separate settings. A Claude Managed Agents environment, the template behind a session's containers, has two `type` fields at different levels, as this TypeScript config shows:

```ts
config: {
  type: "cloud",
  networking: { type: "limited", allow_package_managers: true, allow_mcp_servers: true },
},
```

The outer field, `config.type`, says where tools run: `"cloud"` for Anthropic's infrastructure or `"self_hosted"` for a container you control. The inner field, `config.networking.type`, sets the network policy, such as the deny-by-default `"limited"`. The form needs two selectors, and the network one can be hidden when `"self_hosted"` is picked, because the `networking` block does not apply there.